**Which npm package calls Claude on Bedrock's US regional endpoint?**

TypeScript code that needs Claude Opus 4.6 over the US regional endpoint (CRIS) of Amazon Bedrock's `bedrock-runtime` supplies the region `us-west-2` to the client and the `us.` prefix in the model ID. The client comes from `@anthropic-ai/bedrock-sdk`, imported as `AnthropicBedrock`:

```typescript
import AnthropicBedrock from "@anthropic-ai/bedrock-sdk";

const client = new AnthropicBedrock({ awsRegion: "us-west-2" });

const message = await client.messages.create({
  model: "us.anthropic.claude-opus-4-6-v1",
  max_tokens: 256,
  messages: [{ role: "user", content: "Write a haiku about rain." }]
});
```

A 400 error can result if the SDK sends API version `2026-10-21`, which Bedrock models numbered 4.6 or lower don't support. `npm install @anthropic-ai/bedrock-sdk@0` installs the last major version before it.